**My worry in litigation is made-up case quotes. Does any Claude customer test for that specifically?**

One customer quoted on Anthropic's Claude for legal teams page said it does. It evaluates every model against 24+ legal-specific scorers, including citation accuracy, ungrounded case quotes, memory leakage and refusal correctness. Its reason was that "in litigation, an authoritative-sounding hallucination is worse than no answer." The customer, without naming a model version, said that Claude wins its internal bake-offs every time on the metrics that matter for legal work, particularly grounding and citation faithfulness. It added that this is why the highest-stakes parts of its pipeline run on Anthropic.